`accountTxsSummary` is a TRES Finance GraphQL query. When it is called with `identificationState: "UNIDENTIFIED"`, it is the same query the TRES UI uses for the "Unidentified Addresses" tab under Accounts. According to the `tres-export-3rd-party-contacts` skill in the TRES Finance plugin for Claude Code, this form of the query already leaves out the organization's own wallets and returns only external counterparty addresses that have not been named yet.

```json
{ "identificationState": "UNIDENTIFIED" }
```